**Q: Our build bundles the app and all of its dependencies together, including the TypeScript Agent SDK. Is the normal package import the right one for that?**

For that setup, use the `/core` entry point instead of the package root:

```typescript
import { query } from "@anthropic-ai/claude-agent-sdk/core";
```

The `/core` entry is meant for applications that bundle the TypeScript Agent SDK together with their own dependencies. It has two version requirements: the entry needs TypeScript Agent SDK v0.3.282 or later, and its types need TypeScript 5.0 or later.

Check your imports before switching, because `/core` leaves out some exports, such as `getSessionMessages()` and `InMemorySessionStore`. If you need one of those, stay on the root entry. Whichever you choose, a given process should import from one entry only.